An import job at a university data team keeps failing on certain rows. Lucía, the developer, marked a URL column as mandatory because the first record she examined had a value there, and now later records about the same platform are rejected.

The records come from Anthropic's Compliance API activity feed (`GET /v1/compliance/activities`), where two types describe LTI platform integrations that Anthropic staff create or update for an organization. The fields differ between them:

- `lti_platform_id`, the UUID of the LTI platform, is always present on both `lti_platform_created` and `lti_platform_updated`.
- `lti_platform_issuer`, the platform issuer URL, is required on `lti_platform_created` but optional and nullable on `lti_platform_updated`.

Lucía should let the issuer column be empty and match updates to their platform by `lti_platform_id`.